**An agent that consults memory while browsing the web**

A research agent on Claude Managed Agents (beta) might need stored notes but have no reason to add to them. If it can write anyway, as the `read_write` default permits, text from a webpage could end up in the memory store, and subsequent sessions would treat it as trusted memory. The concern applies to any untrusted input, not only web content. Unless writing is a requirement of the job, give the agent the access level that blocks saving: `read_only`.